**A colleague told me Anthropic Sandbox Runtime doesn't support any bubblewrap older than 0.5.0. Is that the minimum?**

No. Anthropic Sandbox Runtime (`srt`) supports bubblewrap, its Linux sandboxing tool, from 0.4.0 on. The README names one exception that needs 0.5.0 or newer: a `denyRead` entry or credential mask naming a path that is not a regular file, such as a fifo, a socket or a device node. The reason is a change in how bubblewrap prepares the mount point for a file bind. An older bubblewrap creates a file at the destination instead of binding over what is there, which fails on a read-only mount and blocks on a fifo, so such an entry cannot be applied.